A compaction request never receives a resumption token under Resumable Messages, the Claude API beta feature in which a token lets a later request continue a stopped turn. The same is true of a response whose resuming request wouldn't fit in the request size limit or in the context window. A short response is a less certain case, since it might not get a token. These cases are not exhaustive, because other conditions can also prevent a token.